Claude Code is an agentic coding assistant built by Anthropic. It runs in the terminal, so a developer works with it from the command line. "Agentic" here means that it behaves as an AI agent: it uses tools and carries out tasks that take several steps. Its purpose is to help with a variety of programming tasks, and the simplest way to picture it is as Claude sitting inside your command line, ready to assist.